Should an alert about flagged Claude messages wake someone at night or wait in a shared inbox? A developer at a restaurant point-of-sale company has to pick a routing rule.

For Enterprise Frontier Safeguards (beta), Anthropic expects these reports, called Safety Cases, to be rare. The required coverage turns on whether the company confirmed the program requirements when it accepted the terms.

If it confirmed them, it must respond to Anthropic's alerts within 48 hours and report back within 7 days. If it applied in the Verification Portal, its security contact must also be reachable 24/7 for these alerts.

If it didn't confirm them, Anthropic doesn't ask for 24/7 coverage, and the company has days, not hours, to respond. The alerts should go to a queue that someone checks every working day.

The developer's first step is finding out which applies.